**Does each old Opus model have its own successor?**

*I figured Claude Opus 3, Opus 4 and Opus 4.1 would map to three different models, since they left at different times.*

All three map to the same one. Anthropic recommends `claude-opus-4-8` (Claude Opus 4.8) for each:

| Model | ID | Deprecated | Retired |
| --- | --- | --- | --- |
| Claude Opus 3 | `claude-3-opus-20240229` | June 30, 2025 | January 5, 2026 |
| Claude Opus 4 | `claude-opus-4-20250514` | April 14, 2026 | June 15, 2026 |
| Claude Opus 4.1 | `claude-opus-4-1-20250805` | June 5, 2026 | August 5, 2026 |

These dates apply to Anthropic-operated platforms such as the Claude API, where requests to any of the three IDs now fail. Amazon Bedrock and Claude Models on Google Cloud (Google managed) set their own schedules.